An analyst at a game studio keeps a spreadsheet of Claude usage per model, copied from the model string in the app's config file. She suspects that the string doesn't always match the model that produced the answer.

The Anthropic Python SDK's OpenTelemetry spans (beta; attribute names can change between versions) settle this. Each span is a timed record of one request, and its response attributes describe what came back:

- `gen_ai.response.id`: the `msg_` ID of the message
- `gen_ai.response.model`: the model that served the request
- `anthropic.message.stop_reason`: why the response ended, such as `end_turn`
- `anthropic.response.service_tier`: the tier, such as `standard`

`gen_ai.response.model` differs from `gen_ai.request.model` in two cases: the code passed an alias, or a fallback model served the request. Grouping her report by `gen_ai.response.model` counts the model that answered, and comparing the two attributes finds the calls where they diverged.